The Risotto plugin for Claude offers eight runbook tools. For reading, there are `list_runbooks`, `get_runbook` and `list_runbook_revisions`. For making changes, there are `create_runbook`, `update_runbook`, `delete_runbook` and `duplicate_runbook`. The eighth, `list_ticket_runbook_history`, lists runbook history for tickets. Each of these is named in the plugin's Claude marketplace listing.